**What registry path do the tunnel images live under? There's no image called `mcp-proxy` in what I was given.**

The proxy's image is named `tunnel-gateway`. A Claude Enterprise MCP tunnel on Docker Compose uses two images, and `.env` addresses both by digest:

```bash
PROXY_IMAGE=us-docker.pkg.dev/anthropic-public-registry/images/tunnel-gateway@<gateway-digest>
TUNNEL_CLIENT_IMAGE=us-docker.pkg.dev/anthropic-public-registry/images/tunnel-client@<client-digest>
```

Replace the placeholders with the digests that you verified, each starting with `sha256:`. Take them from the MCP tunnel releases page rather than from the registry, because older signed releases also pass the signature check.

These addresses are the defaults. If you copied the release to a private registry, put your copies' addresses in `PROXY_IMAGE` and `TUNNEL_CLIENT_IMAGE` instead. That applies to any install, whether it's the tunnel's first or a further one.